Someone who uses Claude under one email address but receives an artifact invitation at a different address can keep using the account they already have. Two conditions limit this: the artifact's owner must be on a Pro, Max, or Ultra plan, and any company domain restrictions remain in force. The Claude changelog announced this on December 10, 2026, in the entry titled "Accept artifact invites with your existing Claude account."